**Activity Feed scopes and connector request writes**

`read:compliance_activities` and `read:org_audit` are the scopes that let a key read the Compliance API's Activity Feed; either one is enough. For Claude Enterprise's beta Connectors API, the feed captures writes made by an Enterprise Admin API key: approving or denying a connector request, and setting or removing a block. Each is filed in the key's organization, with the key shown as an `api_actor`. Reads add nothing to the feed, and neither does a write that changes nothing.